**When the Claude cost report gives me a "day", where exactly does it start and stop? I don't want to double count midnight.**

Each entry in the `data` array returned by the legacy `GET /v1/organizations/cost_report` endpoint is a time bucket with three fields: `starting_at`, `ending_at` and a `results` array of cost items. The start is inclusive and the end is exclusive. Anthropic's sample daily bucket has these bounds:

```json
"starting_at": "2025-08-01T00:00:00Z",
"ending_at": "2025-08-02T00:00:00Z"
```

That covers August 1, 2025, from midnight to midnight UTC, and the instant `2025-08-02T00:00:00Z` falls outside it, so adjacent days don't overlap. A day with no costs still appears, with an empty `results` list. This endpoint is part of the legacy Usage and Cost API, and new integrations should use `GET /v1/organizations/analytics/cost`.